# Decision Guide: Judgment Calls in a Portfolio Rebalance Review

The `portfolio-rebalance-review` skill in Anthropic's Claude for Financial Advisors plugin tells Claude how to resolve several situations that arise during a review.

**Did the advisor name an account or a household?** Use exactly what was named, with no silent widening or narrowing. Either is valid, because firms differ on the level at which they judge compliance and risk tolerance. The named subject determines the drift denominator, the flags and the memo.

**Does the request look like meeting preparation?** An agenda, talking points or what has changed since the last meeting belong to the `/pre-meeting` skill. Answer the portfolio question, offer `/pre-meeting`, and leave the meeting material out of the review.

**Is a relevant system missing?** At the outset, state which systems will be used and which relevant ones are unconnected, counting only those that were searched for and returned no tools. The advisor's word that a system isn't connected is not the test. Offer in one line to connect one, then carry on with the best pass the connected systems allow. Skip any provider the advisor has already said they don't have.

**Is the data coming from a custodian such as Schwab?** Expect registrations, holdings, cost basis, tax lots and recent flows. Performance, benchmarks and model/target allocations are not covered. Distributions are reported, while RMD (required minimum distribution) status comes from the advisor or a manual source.

**Is a benchmark return tied to this household or account?** If a performance report states the household's benchmark, present the return as the household's. A bare benchmark field for a position or an index does not establish that tie, since a platform may return an asset-class index figure. In that case, name what the figure is measured against or mark the comparison "— pending assigned benchmark".